**Q: My Redshift query finished. How do I actually get the rows out of the Data API, and what shape are they in?**

Use the `GetStatementResult` action, sending the statement's `Id` and, when paging, a `NextToken`. Per the redshift-api skill in Anthropic's claude-tag-plugins repository, the Amazon Redshift Data API responds with `ColumnMetadata`, `Records`, `TotalNumRows` and `NextToken`:

```json
{
  "ColumnMetadata": [{"name": "id", "typeName": "int8", "nullable": 0, ...}],
  "Records": [
    [{"longValue": 42}, {"stringValue": "foo"}, {"isNull": true}]
  ],
  "TotalNumRows": 1234,
  "NextToken": "..."
}
```

Each record is an array of typed fields, not bare values. In the example, the integer arrives under `longValue`, the text under `stringValue`, and the null as `{"isNull": true}`.